**Q: Does it really matter for speed whether compaction on the Claude API happens at a threshold or in the background? I'd like actual numbers.**

It mattered a lot for the slowest turn in the Claude Cookbook's latency optimization demo, published November 2, 2026. The demo ran ten insurance claims in one conversation, each adding about 8K tokens. With compaction at a 50K-token threshold (beta `compact-2026-01-12`), one turn waited 21.4 seconds while the summary was written. With background compaction, where a separate on-demand request (beta `compact-2026-09-04`) produced the summary, the longest wait was 4.9 seconds. That was in line with 5.4 seconds for no compaction at all. Median waits were closer: 4.1 seconds at a threshold and 3.3 seconds for the other two. Latency changes with service conditions, so your results may differ.